A server that lists its resources for a client under MCP (Model Context Protocol) 2026-07-28 must return more than the list. Alongside the `resources` array of `Resource` objects, it has to include a string `resultType`, a number `ttlMs`, and a `cacheScope` of either `"public"` or `"private"`. It may add a `nextCursor` string, a `_meta` value of type `ResultMetaObject`, and extra keys beyond these. The type describing this `resources/list` result is `ListResourcesResult`.